Before a translator's engagement begins, a travel company learns she will do the work from a different state than first described. The hiring manager asks counsel whether the analysis already written still holds.

The worker-classification skill in the employment-legal plugin of Anthropic's claude-for-legal repository carries a jurisdiction assumption that speaks to this. Its analysis applies the tests operative in the jurisdictions identified at intake. The skill states that classification rules vary materially by state and country, and that the test governing one purpose, such as federal payroll tax, often differs from the test governing another, such as state wage/hour.

Two changes can undercut the result: the work being performed in a jurisdiction that was not analyzed, and a new purpose being added later. In either case the skill warns that the analysis "may not apply as written." The translator's new state falls under the first.